Three real changes to a Managed Agents agent that stands at version 1 leave it at version 4, because every effective change adds one immutable, sequentially numbered version. A request that alters nothing doesn't move the counter and simply returns the version already in place. An agent here is the stored configuration (model, system prompt, tools and so on) that sessions reference by ID. The operation that drives this numbering in Claude Managed Agents is the agent update, `POST /v1/agents/{id}`.